**Worked example: closing Step 6 of the Claude Code Migration Kit**

Suppose a team has finished a structure-preserving port of a command-line tool with the Claude Code Migration Kit and reaches Step 6 (Match behavior).

*Choosing the judge.* The team's old tests drive the CLI. Tests that hit the public surface (CLI, API or exported interface) are the judge, so the team runs them against the new code. Had the tests imported source-language internals, the judge would be the portable parity harness built with `prompts/00b-judge-setup.md`, run against old and new code with the results diffed.

*Trusting the judge.* The kit treats the old code as the executable spec. The judge was validated against deliberately broken code before anyone relied on it, and the README says to keep it running for the whole migration, until the end.

*Triage.* For each failure, the team also runs the test against the old code, labels it regression, inherited or environment, and burns the queue down.

*A suspicious result.* If the referee were to fail everything, the team would debug the referee first, since the kit holds that such a referee is usually broken, not right. In one of the kit's early test runs, every reported divergence was false. The causes were two comparator bugs, whitespace handling and JSON.stringify converting NaN/-Infinity to null, and none lay in the port.

*The done-gate.* Two conditions must both hold: every test in the parity referee passes, and the original suite has been re-run on the original code with zero inherited failures. The team documents both counts in the report. A redesign migration with no inherited suite would instead be gated on the built parity referee's scenario list, signed off by the human.